**Q: Can I put a VAT number on my Claude Pro account? And once I do, will my earlier invoices show it too?**

You can add one, but it won't reach back to earlier invoices. A paid Claude account on a Pro, Max, or Ultra plan purchased on the web lets you add a tax ID or VAT ID to your billing details. As with every change to billing details, it applies to future invoices only. Anthropic can't edit or reissue an invoice after it has been issued, so invoices dated before you added the VAT ID stay as they are, and the change appears starting with your next invoice.